The thinking `display` setting on the Claude API defaults to omitted on Fable 5/5.1/5.2, Mythos 5/5.1/5.2, Opus 4.7+ and Sonnet 5+. Under that default, the thinking text in a streamed response is empty. Summaries of the thinking are opt-in: the request adds `display: "summarized"` inside the `thinking` object, as in this TypeScript call to Claude Opus 5.6.

```typescript
const stream = client.messages.stream({
  model: "claude-opus-5-6",
  max_tokens: 64000,
  thinking: { type: "adaptive", display: "summarized" },
  messages: [{ role: "user", content: "Analyze this problem" }],
});
```